Claude Sheets, the beta spreadsheet in Claude for Pro, Max, Ultra, Team, and Enterprise plans, has layout controls you can use without asking Claude. Right-click a row number or column letter to freeze, group, move, or resize it. Select cells, right-click, and choose "Merge cells" to merge them. "Number format" in the toolbar shows numbers as currency, percentages, dates, and more. When Claude Sheets recognizes a block of cells with a header row as a table, it applies a table look and keeps the header in view as you scroll.